**Judging an eval reply against a rubric**

To have a second model decide whether a result is correct, write two concrete conditions: `PASS if <what a correct response contains>.` and `FAIL if <what a wrong or missing response looks like>.` Put them in the body of a file such as `graders/criteria.md` in your Claude Code plugin eval case. `claude plugin eval` treats each file in that folder as a single check made once the run is over. The frontmatter below marks the file as an `llm` grader:

```markdown
---
type: llm
---
```